`@path` and `--transform` cover the two ends of a request in the Anthropic CLI (`ant`), the shell client for the Claude API. On the way in, `@path` inlines a file's contents, and it works inside a body passed on stdin or inside a structured flag value. On the way out, `--transform` takes a GJSON path, an expression that selects fields from JSON, and extracts those fields from the response with no need for `jq`.